**Q: My hook reads a text setting from my plugin's `.local.md` file, but when a user wraps the value in double quotes, the quotes come through too. How do I get the bare value?**

Add a final `sed` step that removes them. The plugin-settings skill in Anthropic's plugin-dev toolkit for Claude Code reads a string field this way, where `FRONTMATTER` already holds the YAML extracted from between the file's `---` markers:

```bash
VALUE=$(echo "$FRONTMATTER" | grep '^field_name:' | sed 's/field_name: *//' | sed 's/^"\(.*\)"$/\1/')
```

The `grep` picks the line that starts with `field_name:`, and the first `sed` removes the field name, the colon and any spaces after it. The last `sed` strips the surrounding double quotes. Replace `field_name` in both places with your own field's name.